**Should my hand-written self-hosted worker for Claude Managed Agents execute every tool call it sees? And how do outputs get back to the session?**

It shouldn't run everything. A custom worker built on the Environments Work endpoints executes only those tool calls that the session's permission policy allows. The SDK workers behave this way, and once you replace them, your code has to follow the same rule.

Outputs go back as events. Your worker returns each result as either a `user.tool_result` event or a `user.custom_tool_result` event. To see how an existing implementation in this beta handles the policy and the result events, consult the worker source in the Python, TypeScript, or Go SDK.